**Why a request starts thinking after a move from Opus 4.8 to Claude Opus 5**

A Messages API body with no thinking configuration behaves differently depending on the model. Sent to Opus 4.7 or Opus 4.8, it produces a response without thinking. Sent to Claude Opus 5, it triggers thinking, because that model treats a missing `"thinking"` field as a request for the adaptive mode. Writing `"thinking": {"type": "adaptive"}` explicitly on Claude Opus 5 is equivalent to writing nothing.